Having handed two tickets to the developers, Owen, a support lead at a ticketing company, doesn't know how often to chase them or how often to write to the waiting venues. One ticket is a full outage and the other has a workaround.

The customer-escalation skill in Anthropic's customer-support plugin sets a follow-up cadence by severity:

| Severity | Internal Follow-up | Customer Update |
|---|---|---|
| **Critical** | Every 2 hours | Every 2-4 hours (or per SLA) |
| **High** | Every 4 hours | Every 4-8 hours |
| **Medium** | Daily | Every 1-2 business days |

SLA means the service-level agreement with the customer. Owen's outage is Critical, so he checks internally every 2 hours and updates that venue every 2-4 hours, or as its SLA specifies. The ticket with a workaround is Medium, which means a daily internal check and a customer update every 1-2 business days.